**Scopes for `recordings_list` and `get_recording_resource`**

`recordings_list` and `get_recording_resource` are the Zoom MCP server's recording tools, and each can fail with a missing-scope error. In the zoom-mcp skill of the partner-built Zoom plugin for Claude, the remedy is to add the scope that matches the tool: `cloud_recording:read:list_user_recordings` when `recordings_list` fails, and `cloud_recording:read:content` when `get_recording_resource` fails.